**Moving through a long session from the keyboard**

A backend developer has worked with Claude Code for three hours and wants to reread what happened after each request without reaching for the mouse. She uses fullscreen rendering, the research-preview mode turned on with `/tui fullscreen`, and its transcript mode suits the job. Pressing `Ctrl+o` switches from the normal prompt to transcript mode, which navigates like `less`:

- `{` and `}` jump to the previous or next prompt.
- `g` or `Home` goes to the top, and `G` or `End` goes to the bottom.
- `j`/`k` or `↑`/`↓` scroll one line.
- `Ctrl+u`/`Ctrl+d` scroll half a page.
- `Ctrl+b`/`Ctrl+f` or `Space`/`b` scroll a full page.

When she is ready to type again, `Ctrl+o`, `Esc` or `q` takes her back to the prompt.